**Vault size limit across credential types**

Vaults in Claude Managed Agents (beta) have a maximum of 20 credentials each. A vault is the store that holds the secrets a session uses. The limit is one of the constraints that cover all credential types, so MCP credentials (keyed by `mcp_server_url`) and environment-variable credentials (keyed by `secret_name`) fall under the same per-vault cap and have no separate allowances.